Suppose a Claude Code user has a message queued during an auto mode check and sends it immediately. The turn is interrupted, the pending tool call never runs, and the beta OpenTelemetry trace shows `decision` `cancelled` with `source` `user_abort` on the `claude_code.tool.blocked_on_user` span. An interruption of that kind during a permission prompt looks the same. When a decision is actually reached, `decision` reads `accept` or `reject` instead, and `source` names its origin, for example `config`, `hook` or `user_temporary`, rather than the thing that ended the wait.